**Who collects logs and distributes updates**

Before choosing a configuration for Claude Desktop on third-party (3P), a team should know whether gathering the app's logs and getting new versions onto devices will fall to it. In one of the three example security profiles both tasks do, because neither telemetry nor logs travel from the app to Anthropic, and Anthropic does not deliver updates. That profile is Locked down. Under Standard, by contrast, telemetry and auto-updates stay on.